**What kind of credential does a Java service need to manage our EFS bucket?**

*I'm building a small Java tool to register and attach our customer-owned storage, and a teammate who isn't an admin offered to supply the token.*

Your teammate's token won't meet the requirements. Admin API requests for customer-owned storage, part of Enterprise Frontier Safeguards (EFS, in beta), have two conditions. Each request must carry an access token with the `org:admin` scope, and the account behind that token must hold the admin role. Both apply to every request in the setup, from registering the bucket to attaching it to a workspace. Switching languages changes nothing, since the Anthropic SDKs for Java, PHP, Ruby and Rust share this rule. Get the token from an account that has the admin role.